A one-key edit is enough to turn on clearing of old tool results in a Claude API request. Nothing is removed until the prompt passes 100,000 input tokens. Past that point the three newest tool use/result pairs remain, no tool is protected by name, no minimum saving applies, and Claude's call parameters stay visible. Calls answered with `status: "running"` are left alone along with their results. That is the default behavior of `clear_tool_uses_20250919`, which needs the beta header `context-management-2025-06-27`. In Python the argument looks like this:

```python
context_management={"edits": [{"type": "clear_tool_uses_20250919"}]}
```